"Why is this query slow?", "How do I index this?" and "How do I optimize this query?" are requests about MongoDB performance or optimization. In MongoDB (Self-Managed MCP), a Claude marketplace plugin, such questions belong to the skill for query optimization and indexing, `mongodb-query-optimizer`. According to the skill's description, it should be used only when a user asks for optimization or performance.